**Isn't `response.content` just the reply string? I want Claude's answer as plain text in Python.**

It isn't a string. After `client.messages.create` in the Anthropic Python SDK, `response.content` holds blocks, and each block has a `type`. The Claude Cookbook's Deepgram notebook (April 10, 2024), which asks Claude for interview questions based on a transcript, builds the plain text by looping over those blocks:

```python
content = "".join(block.text for block in response.content if block.type == "text")
```

The condition `block.type == "text"` selects only the text blocks, so `.text` is read from those alone. Joining with an empty separator concatenates them into a single string, `content`, which you can then print or process further.